Added workspaces let an administrator divide a Claude Console organization, the kind for building with the Claude API, by team or by environment. They sit beside the default workspace, which every organization has. Each workspace that is added can have its own members, its own spend limits, and its own rate limits.